A plugin marketplace that Claude Code fetches from GitHub or another git repository follows the repository's default branch unless you choose something else. You can choose a branch, a tag, or a commit on a branch or tag, written as its full SHA in lowercase. Commit SHAs carry two limits: they need Claude Code v2.1.324 or newer, and they are refused when the marketplace has a reserved name like `claude-plugins-official`. The field for this choice is `ref`, on `github` and `git` marketplace sources.

```json
{ "source": "github", "repo": "acme-corp/plugins", "ref": "main" }
```